**Side by side: the writer and the reader of EFS retained data**

Writing and reading are separate jobs in the CloudFormation stack for a customer-held Amazon S3 bucket under Enterprise Frontier Safeguards (EFS). Anthropic assumes `anthropic-efs-${RoleDigest}-ingest` to store retained data and `anthropic-efs-${RoleDigest}-read` to fetch it. Every folder in the table is also granted under `safeguards-data/`.

| | Ingest | Read |
|---|---|---|
| Inline policy | `anthropic-ingest` | `anthropic-read` |
| Object actions | `s3:PutObject`, `s3:AbortMultipartUpload`, `s3:ListMultipartUploadParts` | `s3:GetObject`, `s3:GetObjectVersion` |
| Folders | `slab/`, `media/` | `slab/`, `media/`, `slab-manifest/` |
| Bucket listing | none | objects and versions in its folders |
| KMS statement | `EncryptThroughS3` | `DecryptThroughS3` |
| KMS actions | `kms:GenerateDataKey`, `kms:Decrypt` | `kms:Decrypt` |

Ingest cannot get back an object that it wrote, and its `WriteSlabAndMedia` statement leaves out `slab-manifest/` altogether. Among the ingest, read, maintenance, media-erasure and verify roles, that folder is open to read and to maintenance, and maintenance is the one that can write and soft-delete there.

Both KMS statements apply to `RetentionKey`, the key that encrypts the bucket, and both require `kms:ViaService` to equal `s3.${AWS::Region}.${AWS::URLSuffix}`. The key is therefore usable by these roles only through S3. Maintenance has the same condition on `EncryptAndDecryptThroughS3`, which grants the same two actions as ingest's statement.

The roles are built alike. Each has a single inline policy named for its job, and each has two trust statements: `AnthropicRolesAssumeWithExternalIdAndPurpose` for `sts:AssumeRole` and `AnthropicRolesNameTheirPurpose` for `sts:SetSourceIdentity`. That pattern repeats in the roles that carry `anthropic-maintenance`, `anthropic-media-erasure` and `anthropic-verify`.